**The `archive` plugin source**

An `archive` source in a Claude Code marketplace entry delivers the plugin as a zip downloaded over HTTPS. Users installing it need network access to the URL and nothing more: no `git` installation and no git account. Operators should pin every archive with `sha256`. With the pin in place, Claude Code refuses a download that has changed. The zip may be at most 256 MiB.